"A field guide to Claude Fable 5: Finding your unknowns" is an article on claude.com, dated July 6, 2026 and filed under the Claude Code product. Its author is Thariq Shihipar, a member of technical staff at Anthropic. The piece describes the patterns he uses before, during and after implementation to uncover unknowns, his term for the gap between what he gives Claude (prompts, skills and context) and the codebase and real-world constraints where the work happens.